Haiku, Sonnet, Opus, Fable and Mythos models can all run an agent in the Claude Managed Agents beta. Haiku contributes `claude-haiku-4-5-20251001` and `claude-haiku-5-5`. Sonnet contributes `claude-sonnet-4-6`, `claude-sonnet-5`, `claude-sonnet-5-5` and `claude-sonnet-5-6`. The Opus choices are `claude-opus-4-5-20251101`, `claude-opus-4-6`, `claude-opus-4-7`, `claude-opus-4-8`, `claude-opus-5`, `claude-opus-5-5` and `claude-opus-5-6`. Fable offers `claude-fable-5`, `claude-fable-5-1` and `claude-fable-5-2`, and Mythos offers `claude-mythos-preview`, `claude-mythos-5`, `claude-mythos-5-1` and `claude-mythos-5-2`. These 20 IDs make up the supported-model list.